**Troubleshooting `ant beta:sessions connect`**

The `ant` CLI command `ant beta:sessions connect <session-id>` attaches to a Claude Managed Agents (beta) session, in the terminal by default or in a browser with `--web`. These are common surprises and their causes.

**I can see the transcript but cannot send anything.** Check the session's state. An archived session, or one that is `terminated`, opens for reading only.

**New events stopped appearing after I scrolled.** Scrolling up with PgUp pauses following. Press End to resume.

**Tool inputs, tool results, token usage and status events are missing.** Those items belong to the detail view. Toggle it with Ctrl+O, or reconnect with `--verbose` (short form `-v`) so that it starts expanded.

**I pressed Ctrl+C and the agent kept working.** In the terminal view, Ctrl+C only detaches, as does Ctrl+D on empty input. Reconnect, which reloads the whole history, and press Esc to interrupt the agent.

**The `--web` URL fails in a second browser.** The printed URL is good for one use, and that use has to happen within two minutes. Reloading the tab that opened it works. For any other place, run the command again:

```sh
ant beta:sessions connect sesn_011CZkZAtmR3yMPDzynEDxu7 --web
```

**Some subagent activity never shows in my terminal.** In a multiagent session, the terminal follows the primary thread alone. That thread does carry the messages between the coordinator and its subagents. To follow all threads, use the browser viewer that `--web` provides.